**Choosing how Claude reviews pull requests**

Teams that want automatic reviews on pull requests and do not want to maintain a workflow file should use the Code Review product. Teams that want to set the prompt, pick the model and define the triggers themselves should write a workflow for the Claude Code GitHub Action instead. That workflow installs the `code-review` plugin and invokes its skill. It is the plugin that the review workflow from quick setup (`/install-github-app`) also runs.